**What happens when an artifact invitation is forwarded**

A forwarded invitation to a Claude artifact can be claimed by the new recipient, because whoever holds the link in the email may accept using their own Claude account. Just one person gets to accept, which is what separates it from the "Anyone with the link" option. Acceptance is narrower where an organization permits invitations only within its parent organization: there, people outside that parent can't accept. This is how inviting people by email works, a beta feature on Pro, Max, Ultra, Team and Enterprise plans.